Getting Claude Code working on Google Cloud's Vertex AI raises several setup questions: what separates OAuth authentication from API key authentication, what happens to environment variables from one session to the next, and how a developer can steer clear of silent authentication conflicts. All three are listed among the things viewers will learn in the on-demand claude.com webinar titled "Ship Code Faster with Claude Code on Vertex AI".